A sales rep's trip has moved from Thursday to Tuesday, and Gareth's training week no longer fits. His rides are planned in intervals.icu, his gym sessions are tracked in Hevy, and his days are run from Google Calendar. Fixing everything by hand means opening each one in turn.

The athletedata plugin lets Claude make these changes, according to its Claude marketplace listing. Claude can schedule and move workouts in intervals.icu and TrainingPeaks, create strength routines and log workouts in Hevy, log meals, and add training to the user's Google Calendar. Gareth can ask Claude to move Tuesday's ride to another day in intervals.icu, create a strength routine in Hevy for the hotel gym, and add both sessions to his Google Calendar. After dinner on the road, he can also tell Claude what he ate and have the meal logged.